**Q: I noticed a skill called `build-zoom-team-chat-app` in one of Anthropic's plugin repos. What is it for, and when should I reach for it?**

It belongs to the partner-built Zoom plugin in Anthropic's knowledge-work-plugins GitHub repository, and it is invoked as `/build-zoom-team-chat-app`. The skill is a background reference for Zoom Team Chat integrations. It is meant to be used after the workflow is clear, once the project has been routed to a chat build, and it is especially relevant when the difference between Zoom's Team Chat API and its Chatbot API matters. Its description names the jobs it covers: user-scoped messaging integrations, chatbot experiences, rich cards, buttons, slash commands and chat webhooks.